**Did Anthropic release integrations between Claude and third-party security tools? How many are there?**

Anthropic announced 28 of them in a Claude changelog entry titled "Introducing integrations with 28 security and compliance tools." They are Compliance API integrations, and their purpose is to connect Claude to the security and compliance tools that an organization's team already runs. Announced does not mean that every one was generally available, though. At the time of the announcement, Anthropic said that some of the 28 were in preview or coming soon, so the count includes integrations that had not yet fully launched.